Marta looks after a shop's price list, a Windows-1252 text file that an older till program reads. Converting it is out of the question, since the till expects that encoding. When she asks Claude Code to update a price, the Edit tool answers `File is not valid UTF-8` and leaves the file untouched.

She can keep the encoding by letting Claude make the change through the shell, which is what the message tells it to do. The command has to read and write the file in its own encoding and keep its other bytes. For a text file like hers, the message suggests `iconv` or PowerShell's `Get-Content` and `Set-Content` with `-Encoding`. If the problem were damaged UTF-8, the suggestion would be a command that works on bytes, such as `LC_ALL=C sed`. The shell route is needed because Edit, Write, and NotebookEdit never convert encodings themselves.